Mei coordinates recorded training sessions for a hospital network's new staff, and her developer has already got Zoom recordings downloading. Mei asks where the files should end up and how anyone will tell which sessions have been handled.

The final step of the recording pipeline example in the Zoom plugin, published in Anthropic's knowledge-work-plugins repository, answers both questions. After the webhook subscription, the fetch through the recordings endpoints and the authenticated download, the example says to store the recordings in your own system and track status. It names S3 and GCS, cloud storage services, as examples, followed by "etc", so other storage is allowed too. For Mei's team, the developer would save each downloaded Zoom recording to storage they control and keep a status for each one, which lets Mei check where a given session stands.